`session.status_idle` is a Claude Managed Agents session event, and a PHP loop tailing the beta event stream treats it as the exit signal only under one condition. The loop breaks when `$event->stopReason->type !== 'requires_action'` and then calls `$stream->close()`. When the stop reason is `requires_action`, the session is waiting on the application, so the loop keeps streaming and answers each paused tool call at that call's own event.

```php
foreach ($stream as $event) {
    // handle the event; answer paused calls here
    if ($event->type === 'session.status_idle' && $event->stopReason->type !== 'requires_action') {
        break;
    }
}
$stream->close();
```